You don't need to remember a skill's name to use it. Describing the job in ordinary English is enough for Claude to choose the matching skill from the Small Business plugin, which is offered on Pro, Max, Ultra, Team and Enterprise plans. If you would rather choose yourself, entering `/` in the chat bar brings up a list to select from. Both routes end with Claude working from the instructions that the selected skill holds for that task.